**Generated code calls a stop method that won't compile**

*My coding assistant wrote a Claude streaming handler in C#, and the build breaks on `streamEvent.TryPickMessageStop`. The name sounds plausible. Am I missing a `using`, or did it get the name wrong?*

The name is wrong, and no import will fix it. `RawMessageStreamEvent`, the type of each item in a Claude API C# SDK stream, has no `TryPickMessageStop` method. The correct one is `TryPickStop`:

```csharp
if (streamEvent.TryPickStop(out var stop))
{
    Console.WriteLine();
}
```

The SDK drops the `Message`/`Raw` prefix when naming these methods, which is also why you'll find `TryPickStart` and `TryPickDelta`. Take care not to swap in `TryPickContentBlockStop` by accident. That is a separate method, for the content block stop event.